The TRES Finance plugin is the official Claude Code plugin from TRES Finance (tres.finance). Its scope is blockchain accounting workflows, ledger management and transaction analysis. It appears in anthropics/claude-plugins-community, Anthropic's GitHub repository of community-contributed plugins. That repository is deprecated: its README warns that it will be archived and then deleted, that plugins installed from this marketplace may stop loading, and that users should find and reinstall plugins at claude.ai/plugins.